How does an application find out that a user's OAuth connection to an MCP server could not be renewed? Claude Managed Agents (beta) re-resolves vault credentials periodically, and for the `mcp_oauth` type it attempts a refresh if the access token is past its expiry. An invalid refresh token or an irrecoverable error from the OAuth server leaves the credential unrefreshed. The signal to subscribe to for that outcome is the webhook event `vault_credential.refresh_failed`.